# How to define a zoom tool for the Claude API in Python

These steps follow the Claude Cookbook zoom tool recipe, which lets Claude ask for a magnified view of part of an image.

**1. Declare the tool.** `ZOOM_TOOL` is a `ToolParam` from the `anthropic` Python SDK. Four integer properties in pixels are required, measured from the image's top-left corner. The property descriptions are shortened here:

```python
from anthropic.types import ToolParam

ZOOM_TOOL: ToolParam = {
    "name": "zoom",
    "description": (
        "Zoom into a rectangular region of an image. Returns the region cropped "
        "from the full-resolution original and magnified, so that small details "
        "become legible."
    ),
    "input_schema": {
        "type": "object",
        "properties": {
            "x1": {"type": "integer", "description": "Left edge, in pixels"},
            "y1": {"type": "integer", "description": "Top edge, in pixels"},
            "x2": {"type": "integer", "description": "Right edge (must be greater than x1)"},
            "y2": {"type": "integer", "description": "Bottom edge (must be greater than y1)"},
            "image_index": {"type": "integer", "description": "Which image, counting from 0"},
        },
        "required": ["x1", "y1", "x2", "y2"],
    },
}
```

**2. Leave `image_index` optional.** It picks the image to zoom into, counting the conversation's images from 0, and it is omitted when there is only one image.

**3. Give the handler the original and the viewed size.** The signature is `handle_zoom(original, view_size, x1, y1, x2, y2)`. Here `original` is the full-resolution image, and `view_size` is the size of the copy Claude saw, produced by the recipe's client-side resize helper `prepare_image()`. The four coordinates live in that copy's pixel space. The handler returns a list of text and image blocks as the tool result content.

**4. Clamp, then validate.** Coordinates are pulled inside the viewed image, and an empty region yields a text block instead of an exception:

```python
view_w, view_h = view_size
x1, x2 = max(0, min(x1, view_w)), max(0, min(x2, view_w))
y1, y2 = max(0, min(y1, view_h)), max(0, min(y2, view_h))
if x1 >= x2 or y1 >= y2:
    return [{"type": "text",
             "text": "Error: invalid region (need x1 < x2 and y1 < y2, within the image)"}]
```